**Questions owners ask about payroll-prep and Gusto**

Payroll-prep is the payroll skill in Anthropic's small-business plugin. These answers describe its instructions for a business that uses Gusto.

**What do I say to start it?**
The skill is intended for any mention of payroll, such as "run payroll," "check the timecards," "did everyone clock out" or "why is payroll so high this week." If the worry is whether payroll clears, it is meant to come after the cash-flow-snapshot skill.

**An employee's time-off request is still pending. Is the day paid as leave?**
No. Leave is pulled with `list_time_off_requests` using `status: approved`, and a pending request becomes a flag. An approved day is paid as PTO or sick time and never as a worked day. Balances are read from `get_time_off_balances`.

**A timesheet shows a different rate from Gusto. Which one counts?**
Gusto's rate counts. Rates and classifications come from `list_employees` with each person's compensations, and a timesheet is never the authority for them.

**Will it fill in a forgotten clock-out?**
It writes only times that you state, and it shows them to you first. The write goes through `record_time` as an `update` of the existing shift, which avoids a second entry. Assumed times are never written. A contractor's confirmed hours show blank clock times when read back, and that is no reason to write them again.

**What do Gusto's blocker messages mean?**
A blocker is something Gusto reports as standing in the way of a run. "check payments unsupported" means you pay by paper check, which the integration cannot stage, so you run that part in Gusto directly. "bank account not connected via Plaid" is fixed by connecting the bank in Gusto's settings. "hourly employees unsupported" can block the whole account even when this run covers only salaried staff.